A support technician keeps hearing that recordings on a conference room PC end without warning, and he suspects the drive is filling up. The app uses the Zoom Meeting SDK for Windows, where the listener interface `IMeetingRecordingCtrlEvent` reports local recording changes through `onRecordingStatus(RecordingStatus status)`. The partner-built Zoom plugin (anthropics/knowledge-work-plugins) handles values including `Recording_Start`, `Recording_Stop`, `Recording_Pause`, `Recording_Connecting` and `Recording_DiskFull`. The last value means that recording stopped because the disk is full, so logging it would test his suspicion. Inside `switch (status)`, the plugin's example does this:

```cpp
case Recording_DiskFull:
    std::cerr << "Recording stopped - disk full!" << std::endl;
    break;
```

Changes to a cloud recording come through a separate callback, `onCloudRecordingStatus(RecordingStatus status)`, which takes the same status type.